**The "will be on after you quit" message in Claude Code**

This line means that Code Mode is off in the current Claude Code session:

```text
Code Mode (experimental) will be on after you quit and start Claude Code again the same way. This session uses the ordinary tools.
```

Code Mode is the experimental feature in which Claude writes JavaScript to make tool calls. To get it running, exit Claude Code and start it again as you did before, with `CLAUDE_CODE_EXPERIMENTAL_CODE_MODE` set to `1` in your shell or user settings. In the new session, look for the line that begins `Code Mode (experimental) is on`.